The connector fix of November 23, 2026 changed two fields of Get Connector Usage in the Claude Enterprise Analytics API: `individual_auth_distinct_user_count` and `managed_auth_distinct_user_count`. In chats reached by the session counting change (a new rule for when a chat counts as a session), both had left out connector users. For most organizations they now include most of those users, so they can rise or replace `null` with a number. The fix covers November 19, 2026 (UTC) and later, with no recount of earlier days.